**Somebody told me a 404 on Claude Academy enrollments always goes away with a new key. I made one and nothing changed.**

That advice covers only one of two causes. The Admin API's `GET /v1/organizations/academy/enrollments` returns a 404 when the key is for a parent organization, and that case is solved by a key created in claude.ai in the organization whose enrollments you want. It also returns a 404 when your organization has HIPAA readiness enabled. That case has no solution: the endpoint isn't available to such an organization, whichever key you send.

The two 404 errors are the same, so the response can't tell you which applies. Check both: where the new key was created, and whether HIPAA readiness is enabled.